**Q: When Claude runs a web search in Claude for Government, does the user's laptop talk to the search provider directly?**

It doesn't. The request travels in two legs. First, the web search request from Claude Desktop passes through your agency's proxy to the Claude for Government service. The service then makes the onward call to the search provider, and that call originates from inside the FedRAMP High boundary.

Because web search routes through the service, the **Allowed network hosts** egress allowlist on the Config page doesn't govern it. Web fetch in Chat and Cowork, which retrieves a specific page, is different: it runs in the app on the device and is checked against that allowlist.